**I'm on Claude's Free plan. I assume connecting my Outlook.com account needs a paid subscription, or at least an IT admin's approval?**

Neither is required. Connecting a personal Microsoft account to Claude, meaning an Outlook.com, Hotmail, Live, or MSN account, works on the Free plan as well as on Pro, Max, and Ultra. No admin has to be involved, so you can set it up yourself through Claude's Microsoft 365 connector. The exception concerns the Team and Enterprise plans: according to Anthropic's changelog, people on those two plans aren't shown the Personal account option.